**Grouping MCP connector blocks by server**

Sorting a Messages API response by the remote Model Context Protocol server involved takes two field names, because the beta MCP connector doesn't use one spelling throughout. A tool-list record (`mcp_tool_listing`, sent with the `mcp-client-2026-09-15` or `mcp-client-2026-11-21` header) gives the server in `mcp_server_name`, the same key used when configuring a toolset in the request:

```json
{ "type": "mcp_toolset", "mcp_server_name": "example-mcp" }
```

A tool call (`mcp_tool_use`) drops the prefix. Along with its `id`, `name` and `input`, it reports the server in `server_name`.